**Who answers when work started on claude.ai resumes in Claude Desktop on 3P**

New replies to a chat that began on claude.ai are generated by the inference provider configured for Claude Desktop once that chat is resumed in third-party (3P) mode; claude.ai isn't the one responding. To carry on, the user selects the chat in the sidebar and sends a message, confirming first if a prompt appears. Any imported conversation can be continued in this way.